Some Kubernetes installs of a Claude Enterprise MCP tunnel marked "This is a beta tunnel" are removed without `helm uninstall`. For these, scale the old deployment to zero and wait for its pods to go, leaving off the uninstall and its `&&`:

```bash
kubectl -n mcp-tunnel scale deployment/mcp-tunnel --replicas=0
kubectl -n mcp-tunnel wait --for=delete pod --timeout=330s \
  -l app.kubernetes.io/instance=mcp-tunnel,app.kubernetes.io/component=gateway
```

Substitute the old install's name if it isn't the default shown. With `kubectl apply`, finish by deleting from the cluster the resources in the install's manifests. With Argo CD, disable automated sync before running anything, and finish by deleting the install's Application.